**Q: Does the Anthropic Python SDK have a client for Claude Platform on AWS? A coworker told me the Bedrock client is the only AWS-related one.**

Your coworker's information predates May 2026. Version 0.101.0 of the Anthropic Python SDK, released on 2026-05-11, added an AWS client for Claude Platform on AWS. It arrived as its own addition, separate from the Bedrock work in the SDK: the Bedrock Mantle client had been created earlier, in version 0.91.0 on 2026-04-07. If your Python project targets Claude Platform on AWS, 0.101.0 is the release that introduced the client for it, so a pin older than that needs an upgrade.